`environments.create`, `agents.create` and `sessions.create` are the three methods, all under `client.beta` in the Anthropic TypeScript SDK, that start work in Claude Managed Agents. The first returns an environment and the second returns an agent. The third ties those two together: its `agent` field points at the agent and its `environment_id` field points at the environment. Because a session requires an agent that already exists, `agents.create()` must have run before any session is created.

```typescript
// environment and agent were created earlier
const session = await client.beta.sessions.create({
  agent: { type: "agent", id: agent.id, version: agent.version },
  environment_id: environment.id,
  async_tools: { type: "enabled" },
});
```